Mei, a first-time manager at a cloud reseller, asks Claude whether any warning signs should come up when she meets her rep Daniel on Thursday, and whether he is falling behind his teammates.

The manager-report skill in the Common Room plugin, from Anthropic's knowledge-work-plugins repository, has coaching flags, which are patterns in a rep's activity such as a big drop or a growing task backlog. They are for 1:1 prep only, so her meeting is the right setting and a team snapshot is not.

Each flag must name the number behind it. A rep is compared only with their own earlier weeks, never with other reps or the team, so Mei sees Daniel against Daniel's history and gets no comparison with his teammates. The skill also has Claude say once that the flags are "prompts for a conversation, not verdicts".